**Keeping enrolled participants informed of new risks**

Participants may leave a study at any time, and new safety information may prompt some to do so. They hear from the investigator, who gives a written summary, takes questions and records the notification, in three situations: information emerges that could change risk/benefit or their willingness to stay, any site has a Suspected Unexpected Serious Adverse Reaction (SUSAR), or a protocol amendment addresses new risks. Newly identified risks also trigger an amended consent form, its submission for institutional review board approval and re-consent of those already enrolled. Anthropic's clinical trial protocol skill covers this in Section 8.3.7.